The Intuit QuickBooks plugin for Claude is different from the older QuickBooks connector. It uses a new Intuit QuickBooks connector, and it adds skills for common bookkeeping tasks. It also lets Claude read and update the general ledger, which is the main record of a business's transactions. The plugin is available in the United States for all Claude plans on web and desktop, and some features depend on the QuickBooks plan.